With the `include_inherited=True` argument, the Python SDK's `client.organization.workspaces.rate_limits.list()` returns all rate limits that apply to a Claude workspace, whether overridden there or inherited from the organization. The workspace ID is the first argument. Looping over the result fetches further pages automatically, and every limit offers `type`, `value` and `source.type`. The call uses the Rate Limits API, so it needs Admin API credentials; the default client reads the Admin API key from `ANTHROPIC_API_KEY`.

```python
client = anthropic.Anthropic()

rate_limits = client.organization.workspaces.rate_limits.list(
    "wrkspc_01JwQvzr7rXLA5AGx3HKfFUJ",
    include_inherited=True,
)

for entry in rate_limits:
    for limit in entry.limits:
        print(f"{limit.type}: {limit.value} ({limit.source.type})")
```